When the `ghp_...` token for a mounted GitHub repository changes, an existing Claude Managed Agents (beta) session can receive the new one in two PHP steps. First, `$client->beta->sessions->resources->list($session->id)` yields the repository's resource ID. Second, that ID is passed positionally along with the session ID and the fresh token. The snake_case `authorization_token` key used when creating the session becomes the camelCase argument `authorizationToken` in `$client->beta->sessions->resources->update`:

```php
$client->beta->sessions->resources->update(
    $repoResourceId,
    sessionID: $session->id,
    authorizationToken: 'ghp_your_new_github_token',
);
```